`GetSkill` differs from `ListSkills` in reach on Claude Platform on AWS. `ListSkills` authorizes `GET /v1/skills` only, whereas the `GetSkill` IAM action authorizes everything below:

```text
GET /v1/skills/{id}
GET /v1/skills/{id}/versions
GET /v1/skills/{id}/versions/{version}
GET /v1/skills/{id}/versions/{version}/content
```

The first three routes read a skill, its versions and one specific version. The last one downloads skill content, which means a principal with read-only access can retrieve skill bytes and is not confined to listing skills.